**Developer API keys and CLI sign-in tokens with MCP tunnels**

A Developer API key or a CLI sign-in token can authenticate a Messages API request to a tunneled Model Context Protocol (MCP) server, as can a Workload Identity Federation token. With MCP tunnels on Claude Platform (research preview), the request must run in the workspace where the tunnel was created, which sets these conditions:

- A CLI sign-in token is for that workspace.
- A workspace-scoped key is scoped to that workspace.
- An organization-scoped key comes with the `anthropic-workspace-id` header set to that workspace.